**I read that HIPAA readiness shuts off local session capture in Claude's Compliance API entirely. True?**

That overstates it. In a Claude Enterprise organization with HIPAA readiness enabled, the local session endpoints (`/v1/compliance/apps/sessions/local`, for sessions on users' machines) keep working, with two changes.

First, they return Cowork and Claude Code sessions only. Local sessions from other products, such as Claude Science, Claude in Chrome, Claude for Microsoft 365, and the Claude add-ins for Google Docs, Google Sheets, and Google Slides, are not returned.

Second, captured session content is stored for 30 days, so an export schedule needs to retrieve transcripts within that window.